**Getting an image file of a web page**

If you need a picture of a page, such as a checkout page, as a file on disk, tell Claude both to take the screenshot and to save it. The image is stored as a file, and Claude's reply includes the path so that you can find it. This works through Claude Code's Chrome integration, which you start with `claude --chrome` once the Claude in Chrome extension is installed. Pro, Max, Ultra, Team, and Enterprise plans can use it; API key authentication, third-party providers, and WSL are not supported.